The owner of a catering company likes the idea of software answering late-night inquiries, but he wants to read the first few dozen replies before anything goes out under his name. Claude for Small Business, Anthropic's package of connectors and ready-to-run workflows, handles this through its default. Every workflow starts in approval mode, meaning that Claude drafts the work, stages it, and then waits for the owner's OK. Once he is comfortable with how the lead replies read, he can let that workflow run on its own. The choice is made one workflow at a time, so freeing the lead responses leaves his proposals and marketing posts in approval mode. If he changes his mind later, he can switch the workflow back whenever he wants.